**Save changes on a new redirect URI: effect on a live app**

**Save changes**, on the **Settings** tab of an OAuth app in the Claude Console, stores a newly added redirect URI. Sign-up with Claude from a connector (beta) needs a registered URI pointing to the developer's authorization server, so one is added only when no existing entry does that. Take care if the app is live: the new URI can start a review, and the review can limit sign-in to test users.